"Generation failed, please start again" appears in an HR product whenever an employee handbook from `claude-fable-5-1` stops without a way to pick it up. Customers lose twenty finished pages each time.

The product uses Resumable Messages, a beta (header `resumption-2026-10-08`) in which a paused response can return a token for resuming. A missing token doesn't have to end the turn. The feature's troubleshooting guidance covers continuing a turn that has no token, along with fixing a request that fails.

The right path depends on `stop_reason`. For `max_tokens`, `server_timeout`, `pause_turn` or `model_context_window_exceeded` without an `available` token, the developer follows the no-token guidance before discarding anything. A value such as `end_turn` means the turn is over. At `refusal`, the product doesn't run that response's tool calls. In the rare `schema_enforcement_failed` case, it discards the response and runs none of its tool calls.